**How a live preview URL ends up on a GitHub issue**

The live preview link posted on an issue is the last step of a chain. Before it, `deploy-preview.yml` deployed the app to S3 + CloudFront from the `agent-runtime` branch, which a Git post-commit hook updates by auto-pushing the agent's commits. Those commits come from a Docker container on AWS Bedrock AgentCore, reached after `issue-poller.yml` and `agent-builder.yml` handle a 🚀-approved issue. This serverless event-driven pipeline is the harness design of anthropics/riv2025-long-horizon-coding-agent-demo.